An internal list of Claude Managed Agents sessions might show each session's name, its grading progress and whether it still exists. A renamed or reconfigured session is announced by `session.updated`. Each iteration that the outcome grader completes is announced by `session.outcome_evaluation_ended`. A permanently removed session cannot be retrieved any more, so its row should be dropped on the strength of the webhook alone, which is `session.deleted`.